An online travel agency runs several scripts against its Claude Enterprise organization at the top of each hour: a roster export, a group sync and a bulk invitation job. Lately some calls are rejected with status 429, although no single script seems busy.

The response is 429 Too Many Requests, which the Admin API returns when a request exceeds a rate limit. Admin API endpoints share one limit of 100 requests per minute for each organization, so the export and the sync draw on the same allowance. Staggering their start times keeps the combined rate down. Larger pages also help, since member lists accept a `limit` of up to 1,000.

Invite creation is counted differently. `POST /v1/organizations/invites` has its own limit of 1,200 requests per hour instead of the shared one, so the developer paces the invitation job against that hourly figure.